A data engineer is building a small dashboard that counts Model Context Protocol (MCP) proposals by stage. His first draft invents buckets such as "open" and "closed", and they don't match what he finds in the files. The vocabulary he needs is set by SEP-1850, the MCP process proposal created 2025-11-20 that defines how SEPs (MCP's proposal documents) are written.

Each SEP file carries a `Status` field with one of eight values: Draft, In-Review, Accepted, Rejected, Withdrawn, Final, Superseded or Dormant. The normal progression is `Draft → In-Review → Accepted → Final`, and Rejected, Withdrawn, Superseded and Dormant are additional terminal states. He replaces his buckets with those eight values and reads them from the markdown header. Because SEP-1850 is Final and preserved as a historical record, it describes the process as accepted and omits any later changes.